# Decision Guide: Does This Request Belong in an Alts Brief?

The alts-brief skill, part of Anthropic's Claude for Financial Advisors plugin, prepares an advisor's brief on a client's alternative investments before a review meeting. This guide sorts common requests by where they are handled.

**You want to know what the client holds and what needs attention.** This is the skill's job. It reports what the alts platforms show and raises flags.

**You want to know which fund or manager to add, drop, or replace.** The skill makes no fund recommendations, so its work ends at reporting and flagging.

**You want to test a different allocation.** Allocation simulations are out of scope. If you ask "what if we added 10% private equity?", the skill directs Claude to tell you that scenario modeling is outside this brief.

**You want the whole household picture.** The skill covers the alts sleeve, meaning the alternative-investment portion of the portfolio. A full multi-asset-class drift review and rebalance prep belongs to a different skill, portfolio-rebalance-review, run as `/portfolio-rebalance-review`. The brief points to it whenever the advisor wants the whole household rather than just alts.

**You want to move money.** The skill never initiates a subscription, capital call funding, or redemption. Those transactions go through your normal workflow on your alts platform, for example CAIS or iCapital. The brief can flag cash needed for capital calls, but funding a call happens on the platform.